The board-minutes skill in Anthropic's corporate-legal plugin (claude-for-legal repository) includes standard language approving the minutes of the prior meeting. For the date of that meeting, Claude is told to check the board calendar in `~/.claude/plugins/config/claude-for-legal/corporate-legal/CLAUDE.md`, the plugin's configuration file. If the date is available there, it goes into the draft. Otherwise Claude is to leave the bracketed text [DATE OF PRIOR MEETING] in place.